An unset `allowedEgressHosts` doesn't turn on Claude Code's sandbox by itself when the local configuration file is the device's only configuration for Claude Desktop on third-party (3P). A file copied to the device with a script counts as local too. In that case Claude Desktop doesn't limit the hosts that shell commands in Code sessions reach, unless `blockReadsOutsideWorkingDirectories` is `true`. MDM enrollment of the device makes no difference, since what counts is a managed source for Claude Desktop itself.